A workflow that has never run hasn't yet shown how it behaves, so its first run in Claude Cowork shouldn't touch real data. Suppose someone is building a task scheduled for every Friday. They duplicate the data, aim the first run at the duplicate, and check what happened. Switching the task over to the live folder waits until they've seen it behave. This habit of testing on copies first applies to new Cowork workflows in general.